Someone who wants to write their own system prompt for a general-purpose workspace should create a standard Claude project, accepting that connectors need manual configuration each time and that nothing updates unless changed by hand. Someone who wants to search the organization's knowledge has a specialized alternative on Team and Enterprise plans. It is provisioned automatically rather than user-created, walks members through recommended connectors, runs on a search-optimized system prompt managed by Anthropic, and improves automatically. That alternative is enterprise search, the "Ask Your Org" project.